Running an unsupported release, or needing a later one, is the reason to migrate an MCP tunnel in Claude Enterprise. No single procedure fits every tunnel, because the route to the current release depends on what is installed today, and the wrong route can cut the tunnel off. To learn which starting point applies, open the tunnel's page in **Organization settings > Tunnels** (claude.ai/admin-settings/tunnels) before choosing any steps.